**When an application needs only raw data from Claude**

Some applications call the Claude API for a JSON object, a piece of Python code, or a bulleted list, and they need exactly that content with nothing extra. A plain request often returns more than the data. According to the Claude Academy course "Building with the Claude API", the cause is Claude's default tendency to be helpful by placing explanatory text around the structured content it produces.